**What does the `@0` mean in the TypeScript Bedrock install, and why does the model-listing example still fail to import?**

The `@0` selects the major version. For Amazon Bedrock's `bedrock-runtime` endpoint, install the Anthropic TypeScript SDK like this:

```bash
npm install @anthropic-ai/bedrock-sdk@0
```

That is the last major version before API version `2026-10-21`. The latest SDK sends `2026-10-21` by default, which Claude models numbered 4.6 or lower don't support on Bedrock; those requests can return a 400 error. Pin the version so a later install doesn't move it.

The import problem most likely has a different cause. Anthropic's example that lists available models also depends on AWS's own Bedrock client, which is a separate package:

```bash
npm install @aws-sdk/client-bedrock
```